A music school's part-time programmer is building a button that lets a teacher swing a pupil's camera toward the piano keys. He wonders what the app must do before it sends the first movement.

With the Zoom Meeting SDK's `IMeetingCameraHelper`, remote control depends on the other participant's permission, so the app first calls `CanControlCamera()`. If that returns false, it calls `RequestControlRemoteCamera()` and then waits for a callback confirming that permission was granted. The Zoom plugin's Windows Meeting SDK guide notes that a return value other than `SDKERR_SUCCESS` means the request failed, possibly because the user has no PTZ (Pan-Tilt-Zoom) camera.

```cpp
if (!cameraHelper->CanControlCamera()) {
    SDKError err = cameraHelper->RequestControlRemoteCamera();
    if (err != SDKERR_SUCCESS) {
        // Request failed - user may not have PTZ camera
    }
    // Wait for callback to confirm permission granted
    return;
}
```

The early `return` keeps the movement calls from running until the pupil's approval has arrived.